**Questions and answers: proposals, content and reputation skills in Anthropic's Small Business plugin**

The answers come from the connector map of Anthropic's Small Business plugin. A connector is a link to an outside tool, and a "required" connector is required only for a skill's connected path.

*Is Canva enough for social content?*
For `social-content-engine` it is, with HubSpot, Mailchimp, Notion, Shopify and Trello as options. With no connectors, the skill produces a calendar, copy and briefs for manual posting. `canva-creator` needs HubSpot as well as Canva.

*What do Shopify and Square add to `canva-creator`?*
The skill reads product photos and prices from the store before asking the owner for them. Unconnected, it turns a brief into a calendar, copy and asset briefs for manual design and posting.

*Do the two document-writing skills share a requirement?*
Both `proposal-builder` and `grant-rfp-writer` require Google Drive or Microsoft 365, and both can use DocuSign and Trello. The grant skill also lists Calendar. The proposal skill also lists Apollo, Atlassian, Canva, Notion and Zoom, plus a ledger or payments connector for pricing history and the deposit invoice.

*How do they work unconnected?*
`proposal-builder` accepts uploads and outputs DOCX or PDF. `grant-rfp-writer` combines a document upload with web search.

*Does `review-reputation` need a CRM?*
A CRM is one of three ways to meet its requirement. A payments connector (PayPal, Square, or Stripe) or a storefront (Shopify or Square) also does. Gmail or Microsoft 365 and Zoho Desk are optional, and the fallback is pasted or exported reviews plus the web.

*Must a site run on Shopify or Wix for `seo-ai-visibility`?*
No, those two are optional. The skill is web-native, requires no connector, and crawls any public site.